**Q: Does my laptop have to stay on for PR Steward to fix my pull request? I assumed it ran in my terminal.**

PR Steward, the pull request agent in public beta on Claude Team and Enterprise plans, does its work in a cloud session rather than in your terminal. The flow has three steps. First, it picks up a problem on GitHub: a failing check, a review comment, or a merge conflict. Second, it works on that problem in the cloud session. Third, it reports back on the pull request itself, where its commits and replies appear. You follow its progress by looking at the pull request on GitHub.